"Server tool" is the Claude API term for a tool whose execution stays on Claude's side. Claude runs it internally and folds the results directly into its response, with no additional user interaction. Web search is an example. A client tool works the other way: the response stops with a `stop_reason` of `tool_use`, the developer's code runs the named tool with the supplied `input`, and that code sends the outcome back in a `tool_result` block.